# How the HIPAA configuration appears in the Compliance API activity feed

The Compliance API lists an organization's recorded activities at `GET /v1/compliance/activities`, and each activity has a type. Several types describe the HIPAA configuration, and they differ in who acted and what the change covers.

`org_hipaa_self_serve_enabled` describes the self-serve flow: a primary owner accepted the Business Associate Agreement and enabled the HIPAA configuration for the organization. `org_hipaa_full_configuration_enabled` is broader in reach. It records the enabling of the unified HIPAA configuration, which extends the configuration to unified Claude, Claude Code cloud sessions and other cloud features. A third type, `org_hipaa_artifacts_terms_accepted`, marks an owner of the organization accepting the terms for using artifacts while the HIPAA configuration is enabled.

Claude Code (local mode) and Cowork (local mode) have their own pair. When the HIPAA configuration is applied to those two products, the feed shows `org_hipaa_claude_code_cowork_restrictions_enabled`. When it was left off for the organization at the time the configuration launched, the feed shows `org_hipaa_claude_code_cowork_restrictions_deferred`, and the configuration remains off until it is applied.

Two related types concern compliance markers, which the API calls taints. `org_taint_added` records a marker being placed on an organization, and `org_taint_removed` records one being taken off. The marker that records an organization's HIPAA configuration is one example of a taint.

Attestations are logged separately. `org_security_control_attestation_updated` covers the organization's attestation for a security control being recorded, changed, renewed or cleared by an administrator. The same type also fires when an attestation is ended automatically, so it does not always reflect an administrator's action.